**Can I see what `claude plugin tag` will do before it touches my repo?**

Yes. Add `--dry-run`, which previews the release without creating the tag. For a Claude Code plugin that lives in a marketplace checkout, the command looks like this:

```bash
claude plugin tag plugins/formatter --dry-run
```

Claude Code prints a plan with five parts:

* The plugin name
* The version, and which file it came from
* The matching marketplace entry, when there is one
* The tag name, in the form `<name>--v<version>`
* The `git tag` and `git push` commands it would run

When the plan shows the version and tag you expect, run the same command again without `--dry-run` to create the tag.